**Q: My understanding is that the trademark clearance and FTO skills in claude-for-legal's ip-legal plugin produce research for counsel and stop short of an opinion. Correct?**

Correct. In the IP Counsel Plugin from Anthropic's claude-for-legal repository, `/ip-legal:clearance` and `/ip-legal:fto-triage` are first-pass triage. Their output is a research package for an attorney, not a clearance opinion, and the plugin's README says the skill states this on every run.

FTO stands for freedom to operate, the question of whether someone else's patent blocks a product, and that skill flags references an attorney should read before launch. Clearance runs on a proposed mark:

```
/ip-legal:clearance "APEXLEAF"
```

That command returns a knockout-hit list, a likelihood-of-confusion factor analysis and flags for attorney review. It does not return a go/no-go.